**Hunting for a separate "scheduler" service for Claude agents and finding nothing. Which API am I supposed to call, and from where in the Python SDK?**

You want the Deployments API, which is part of the Claude API itself. It creates and manages scheduled deployments for Claude Managed Agents, meaning agents that start sessions on a recurring cron schedule, and it also lets you inspect their run history.

The feature is in beta, and its beta header is `managed-agents-2026-04-01`. In the Python SDK, creation sits under the `beta` namespace:

```python
deployment = client.beta.deployments.create(
    name="Hourly queue review",
    agent=agent.id,
    environment_id=environment.id,
    initial_events=[
        {
            "type": "user.message",
            "content": [{"type": "text", "text": "Review the queue."}],
        },
    ],
    schedule={"type": "cron", "expression": "0 * * * *", "timezone": "America/New_York"},
)
```